**"Error executing tool" in the MCP Inspector**

A message such as "Error executing tool find_available_rooms", shown on its own in the MCP Inspector, reports that a call to an MCP server's tool failed without saying why. The cause is in the MCP server's log. When the booking API behind a room booking server is down, for example, the log reads "All connection attempts failed". In the browser, the Inspector shows the log in its Console tab. On the command line, the log appears in the terminal.